Twenty turns into a cached Claude API conversation, an application may need to hand Claude a new operator rule. Rewriting the top-level `system` value is the wrong move, since prompt caching works by prefix match and an edit there discards the cached content from the changed byte onward. The better route leaves `system` alone and adds the rule at the end of `messages` as `{"role": "system", "content": ...}`. This is called a mid-conversation system message. Only some models accept it, and the others reject the request with HTTP 400.